A recruiting assistant on Claude Fable 5.2 has an interview-scheduling tool that works only after the recruiter links a calendar. The developer declared it at the start with `defer_loading: true`, expecting it to stay dormant, yet the model found and called it before any calendar existed.

The request also includes the tool search tool of the Claude API, and search can find and call a deferred tool. With tool search present, a tool stays out of `tools` until it is actually available.

On the turn the calendar is linked, append the tool with `defer_loading: true` and announce it with a `tool_addition` block in an appended `role: "system"` message that follows a user message (beta `mid-conversation-tool-changes-2026-07-01`). Preserved thinking, which checks `thinking` blocks against the earlier conversation, stays valid because an unreferenced deferred tool is outside the compared prefix.